**The three Mobile app restriction options**

Mobile app restriction, an organization setting on Claude Team and Enterprise plans, offers three options that determine which Claude Mobile apps accept a work account. No restriction lets Claude for iOS, Claude for Android, and Claude for Intune all work. Block unmanaged apps blocks Claude for iOS and Claude for Android while Claude for Intune keeps working. Block all mobile apps blocks all three.